Every Monday, a site reliability engineer named Dana wants to see which automation accounts her colleagues added to their Claude organization recently. Her plan is to download every account, sort by date in a script, and read the top few rows.

She can skip the sorting step. The List Service Accounts endpoint of the Claude API's beta organization API, `GET /v1/organizations/service_accounts`, returns service accounts ordered by creation time, newest first. The most recent additions are at the start of the first page, so a small page is enough:

```bash
curl "https://api.anthropic.com/v1/organizations/service_accounts?limit=5" \
    -H 'anthropic-version: 2026-10-21' \
    -H "Authorization: Bearer $ORG_ADMIN_TOKEN"
```

This returns the five newest unarchived accounts, since archived ones are excluded by default. `$ORG_ADMIN_TOKEN` must be an OAuth access token with the `org:admin` scope; an Admin API key is not accepted.